**Q: Building a research helper over scientific papers in PDF. It has to understand the figures and back up its claims. Which Claude features should I look at?**

Two Claude Platform features match those two requirements. PDF support covers the reading: you send PDFs to Claude, and it can read the text, pictures, charts and tables in them, so a paper's figures and result tables are within reach along with its prose.

Citations covers the evidence. With that feature, Claude's answers about your documents cite the exact passages that support each claim, which lets a reader go to the cited passage and check the statement against the paper.